A team debugging a late notification from Claude Managed Agents wants to know when the session changed state and when Anthropic attempted the delivery that arrived. A webhook provides each of these separately. The time of the attempt comes from an HTTP header named `webhook-timestamp`, which accompanies every delivery. The time of the underlying event, such as a `session.status_terminated` when a session ends on completion or on error, comes from the body's top-level `created_at` field. A timeline of session activity should be built from the body field.